Nothing in the agent config of a fitness studio's scheduling assistant says `always_ask`, yet a bulk rescheduling job froze on a tool call and never moved again. The assistant is a Claude Managed Agents (beta) agent using dynamic workflows, and the job is a workflow run.

A tool call pauses for confirmation in two cases: under `always_ask`, or under `auto` with no determination. The studio's tools use `auto`. Its client loop answers only `agent.custom_tool_use` events whose `evaluated_permission` is `allow`, so a paused call gets no reply and waits indefinitely.

The loop needs one more branch, answering each `agent.tool_use`, `agent.mcp_tool_use` or `agent.custom_tool_use` whose `evaluated_permission` is `ask`. When no person is present to decide, the branch denies the call. It must not allow every call, because that would turn `always_ask` into always allow.